**I was going to flip on all my good latency changes at once, message threads included. Any catch?**

There is one. A message thread in the Claude API is a latency change that stops re-sending the conversation, and it excludes some other latency changes. In a measured latency search, where sets of changes called combinations are tested on an eval, changes that can't run together never share a combination.

Find out which of your changes a message thread excludes, then build alternatives: one combination with the thread switched on and the excluded changes off, and another with those changes on and the thread off. Each alternative runs on every model, effort and thinking configuration you carried forward, with the results in the same table as the rest.